**Decision guide: where a Claude credential should come from**

With API version `2026-10-21`, the `ant` CLI and the Claude SDKs handle credentials more strictly. The right place for an API key or authentication token depends on who runs the code.

*A person working at a terminal.* Use `ant auth login`, or export `ANTHROPIC_API_KEY`. Version 2.0.0 of `ant` has no `--api-key` or `--auth-token` flag, because anything typed as a flag value shows up in shell history and process listings. The flags had printed a deprecation warning since v1.27.0, and a command that still includes one now stops with `flag provided but not defined`. For a token, set `ANTHROPIC_AUTH_TOKEN`.

*A script whose key lives in a secret manager.* Pipe the value in:

```bash
op read op://vault/anthropic/api-key | ant --api-key-stdin models list
```

`--auth-token-stdin` does the same for a token. Both flags consume standard input completely, so the request body of such a command has to come from flags.

*An application that must not depend on its host's settings.* Pass exactly one credential to the constructor. The PHP SDK then reads nothing from the environment or from a profile on disk. Even on a machine where `ANTHROPIC_API_KEY` is set, `new Client(authToken: $token)` sends the token alone, while earlier PHP releases added the environment's key to it.

The Ruby SDK behaves alike. `Anthropic::Client.new(api_key: api_key)` uses that key with no fallback. Its credential arguments are `api_key:`, `auth_token:`, `credentials:`, and `config:`, and supplying two or more raises `ArgumentError`. Older Ruby releases raised only for `credentials:` combined with `config:`. For other pairs they sent the key when there was one and the token otherwise. A `nil` argument is treated as absent, and the Ruby platform clients follow their own rules.